Two dashboards at a sports league broke on the same afternoon, after an administrator switched off the Compliance API. Both list Claude add-ons, yet one logs `400` and the other logs `404`.

Both call `GET` endpoints of the Plugins API for Claude Enterprise with keys that have `read:compliance_org_data`, a scope that grants plugin reads only while the Compliance API is on. With it off, a key that has this scope but neither `read:plugins` nor `read:org_audit` gets `400`. A key with no organization of its own is the exception: it gets `404` on every request while the Compliance API is off.

The first dashboard can move to a key with `read:plugins` or `read:org_audit`. The second dashboard's key keeps returning `404` until the Compliance API is back on.

The Plugins API excludes Claude Console organizations and organizations with HIPAA readiness enabled.